Requests from a ski-resort concierge bot work all morning and then begin to fail, with no code change in between. Each request carries a stored ID for a snow-report PDF that was uploaded at dawn with a short lifetime.

The PDF lives in Claude Platform's Files API, and the upload set `expires_in_seconds`. A Messages API request that references an expired file fails, so every call holding that `file_id` breaks once the time has passed.

The expiry can't be changed after the upload. The fix is to upload the report again with `client.files.upload` in the TypeScript SDK (0.119.0 or later, no beta header) and to use the new `id`. To avoid a repeat, the bot can store the `expires_at` value returned with each upload and refresh the file before that moment, or choose a longer lifetime, up to 7,776,000 seconds (90 days).